The lead of a small game studio notices that teammates switch on Claude Code's quicker replies for one debugging session and then forget, so later sessions keep starting at the higher per-token price. She wants speed to be a deliberate choice each time. The `fastModePerSessionOptIn` setting does this:

```json
{
  "fastModePerSessionOptIn": true
}
```

It is a Boolean, defaults to `false`, and works in any settings file, including the project's `.claude/settings.json`. Once it is `true`, a saved `fastMode: true` stops turning fast mode on at session start, and each person has to run `/fast` in every session where they want it. One exception remains: `fastMode: true` passed through the `--settings` flag still counts for that session, unless managed settings are what set `fastModePerSessionOptIn`.